`disableAllHooks` can stop the Claude Tag reply reminder, a hook the control plane supplies, from running on a Claude Code self-hosted runner. Look for it in `managed-settings.json`, in the runner user's `~/.claude/settings.json`, and in the repository's `.claude/settings.json` or `.claude/settings.local.json`. In managed settings, `allowManagedHooksOnly` or a `strictPluginOnlyCustomization` that covers hooks can also turn it off. The symptom is that Claude Tag sometimes doesn't post its reply in Slack. Self-hosted environments are in public beta on Team and Enterprise plans.